Effort is the control for thinking in Claude's Managed Agents, and it is set on the agent's model. It takes the place of extended thinking, the legacy feature in which a developer supplies `thinking.type: "enabled"` and a `budget_tokens` value for Claude to reason against. That developer-chosen budget exists only on the Messages API, so an agent has no equivalent field to fill in. Someone porting a Messages API integration to Managed Agents drops the token budget and picks an effort level.